An operations lead at a research boutique is writing a cheat sheet for colleagues who use the market-researcher plugin from Anthropic's anthropics/financial-services repository. People keep asking him what wording will bring up the industry-report workflow. The answer is in the description of the `sector-overview` skill, which lists six trigger phrases: "sector overview", "industry report", "market landscape", "sector analysis", "industry deep dive" and "thematic research". His cheat sheet therefore suggests requests such as "Give me a market landscape for specialty chemicals" or "I need an industry deep dive on freight logistics." Each one contains a listed phrase. The skill behind those phrases creates industry and sector landscape reports covering market dynamics, competitive positioning, key players and thematic trends.